A freelance illustrator reads a colleague's message saying that the design tool they both use from Anthropic has a new home. She wants to know where it went and whether her plan includes it.

The tool is Claude Design. On December 1, 2026, Anthropic's changelog on claude.com published an entry titled "Claude Design has moved into Claude." According to that entry, Claude Design now lives inside Claude as an artifact type, meaning one of the kinds of artifact that Claude offers, and it is there on every plan. Whichever plan she is on, she can find Claude Design in Claude itself. Her older work needs separate attention, because the same entry says the standalone site at claude.ai/design closes on December 14, 2026, and projects there should be moved or downloaded before then.